**Controls for write actions on the remote Microsoft 365 connector**

Microsoft Entra enforces three of the four write-action controls for the remote Microsoft 365 connector in Claude Desktop on 3P. Opening the admin consent link and selecting **Accept** gives write actions to every user. Revoking the write scopes for the tenant and granting them user by user limits them to specific users. Revoking alone gives them to nobody. `toolPolicy`, enforced in Claude Desktop managed configuration, is the fourth: it blocks write tools on the devices that shouldn't have them. It goes in the `m365` entry of `managedMcpServers`:

```json
"toolPolicy": {
  "outlook_send_mail": "blocked",
  "outlook_create_event": "blocked",
  "sharepoint_upload_file": "blocked"
}
```